**How do I stop people from uploading their own skills and plugins in claude.ai?**

In your Team or Enterprise organization, go to **Organization settings > Plugins & skills > Policy** and switch **User-created skills** off. Members then can't upload or create skills, and the plugin options vanish from the **Add** menu on their plugins page, so one toggle handles both. If your settings show **Policy** as a standalone page, open it and use **Members can create plugins**, which is the setting to turn on or off in that layout.

Developers working in the Claude Code command line are handled differently: the counterpart to this control there is Claude Code's managed settings, which have keys for restricting what users can install.